The agents behind a property-management app look up work orders through an internal MCP server that rejects any request header it doesn't recognize. The team exports traces from self-hosted Claude Managed Agents, and its allowlist was built against release 0.18.0. Before moving to 0.20.0, a developer asks whether the list is still complete.

One header may be missing from it. When traces are exported, the 0.20.0 server forwards a caller's `tracestate` header along with `traceparent`. This behavior differs from 0.18.0, so an allowlist that covers only `traceparent` no longer matches what the server can send.

The developer allows `tracestate` on the work-order MCP server. The same change belongs on every other MCP server or model gateway in the deployment that rejects unknown headers. The condition is trace export, so this step concerns deployments that export traces.